Web search and fetch restrictions are the Claude Managed Agents feature built around `allowed_domains` and `blocked_domains`. These settings follow rules, and they come with validation errors. Their behavior when something is changed mid-session, meaning while a session is already underway, is defined as well. The two domain settings do not act alone: `allowed_hosts` applies in a session, and so do the web settings that the organization has in the Console.